**A passing check isn't a full match**

A platform lead at a fintech startup planned to mark each remote dev box as fully configured whenever Claude Desktop showed no policy complaint there. One box passed, although its own settings replaced part of the company's policy.

Claude Desktop 3.6556.1 or later asks Claude Code on an SSH host which permission rules apply there. The answer is Claude Code's own report from the host, not proof. The check passes as soon as Claude Code lists one of the sent deny or ask rules as managed policy. That holds even if the host's own managed settings supply that rule or replace other parts of the organization's policy.

A failed check doesn't enforce anything either: it blocks nothing, and the session continues. The lead should treat the check as a signal and review each box's Claude Code managed settings directly.